Priya runs a small data team and is connecting an internal tool server to Claude Code. Its configuration is a block of JSON that contains an access token, and she would rather not type that token as part of a command.

Claude Code 2.1.327 added a form of `claude mcp add-json` for this. When the last argument is a single dash, the command reads the MCP server's JSON from stdin, the standard input stream:

```bash
claude mcp add-json <name> -
```

She replaces `<name>` with the server's name and supplies the JSON on stdin, so the token can stay off the command line. One limit applies: this form is not available inside a Claude Code session, so Priya runs it from her own shell.